**For code that should survive future Claude model upgrades, is low effort or thinking off the safer speed knob?**

Low effort is the safer choice. Claude models fall into two groups: those that let you turn thinking off through `thinking.type` on the Messages API, such as Claude Haiku 5.5, and those that always think, such as Claude Sonnet 5.6. A request that turns thinking off fails when it reaches a model in the second group. Low effort works on both groups, so the same code keeps running when the model changes. When moving to Claude Sonnet 5.6 from a thinking-off setup, start at `low` effort. Turn thinking off when you've measured that a short task is still too slow at `low` effort, or while running code that was built and tested with no thinking until you can test it again.